**Reading and signing Anthropic's data processing document**

Commercial customers who want to read Anthropic's addendum on data processing, or put a signature on it, have an article that explains how. It sits with the other privacy articles for API, Console, Team and Enterprise customers in the Commercial Customers collection on privacy.claude.com, the Anthropic Privacy Center. The document is called the Data Processing Addendum (DPA), and the article is titled "How do I view and sign your Data Processing Addendum (DPA)?"